Cutting off the old proxy is the first step when the machine behind Claude Code's self-hosted Agent Proxy may be exposed beyond its Agent Proxy key. Begin with the suspected-compromise steps for each environment secret, but don't start new runners yet. After that, revoke the Agent Proxy key. Then shut down the old proxy and remove the access of its cloud identity.